**Q: One kind of call works for us on Claude Platform on AWS. If we start using another part of the API, is our IAM policy already good?**

Verify it first. On Claude Platform on AWS, each API capability requires specific IAM actions, so a policy written for one capability covers another only if it also grants the actions that the second one needs. The reference at `https://platform.claude.com/docs/en/api/claude-platform-on-aws-iam-actions.md` lists the IAM action names, the resource ARNs and policy examples for each capability. Find the capability you are adding, compare its required actions and ARNs with your policy, and copy the exact names from that reference.